Three reference files in the `config-guide` skill for @Claude, part of the claude-tag-troubleshoot plugin, divide their topics as follows. `connections-and-presets.md` covers presets, connections (OAuth / MCP) and how to install one. `github-and-instructions.md` covers GitHub repositories and custom instructions. `best-practices.md` covers profile layout, read-only versus read/write access, and rollout.